**Q: Ninety minutes isn't long. What will I have in hand when Anthropic's Claude Code, Level 2 workshop ends?**

Anthropic says attendees leave with four things. The first is your own project specced, with its first piece built, tested and in a reviewed pull request. The stated outcome is that first piece, not the finished project. The second is a REVIEW.md file and automated code review on every pull request. The third is a scheduled run that has work waiting for you each morning. The fourth looks ahead: your next project to hand off to Claude Code, plus one measure to track for 30 days.